Only the relevant portion of a retrieved webpage or PDF has to occupy the context window when a Claude 4.6 or later model, or Claude Mythos Preview, can first pass the content through code it wrote. Fewer tokens are consumed and response quality is maintained. Claude Platform names this web fetch capability dynamic filtering. It has a data retention side effect: tool versions from `web_fetch_20260209` onward rely on it, and that keeps them out of Legacy ZDR and EFS ZDR (Zero Data Retention) eligibility by default.